**Gitignored skills, agents and commands in a new worktree**

Keeping your project's skills out of git doesn't remove them from a Claude Code session that runs in a worktree, a separate working directory on its own branch. Starting with Claude Code v2.1.277, such a session falls back to the skills in the main checkout whenever the worktree's root lacks a skills directory. The two sets are never combined: a worktree that carries its own copy uses that copy alone. Agents and commands follow the same fallback. The directories involved are `.claude/skills`, `.claude/agents` and `.claude/commands`.